**Preflight checklist: before the first session that depends on repository skills**

Run through these checks before relying on skills stored in a GitHub repository with Claude Managed Agents (beta, header `managed-agents-2026-04-01`). Repository skills are `SKILL.md` directories that the platform discovers when a session mounts the repository with a `github_repository` resource.

1. **The session runs in a cloud sandbox.** Discovery takes place only there. Self-hosted sandboxes have no support for GitHub repository resources, and on Amazon Bedrock agents take their skills from folders instead of from GitHub.

2. **The agent still has its `read` tool.** This tool belongs to the agent toolset and is on by default. Discovery depends on it, so if someone turned `read` off, the agent loads no repository skills at all.

3. **Every skill sits at the exact path.** The pattern is `.claude/skills/<skill-name>/SKILL.md`, measured from the repository root, with a single directory level for the skill. `.claude/skills/code-review/SKILL.md` qualifies. Supporting files may live inside the skill's directory: `.claude/skills/release-process/scripts/run_checks.sh` can accompany `.claude/skills/release-process/SKILL.md`.

4. **The token can reach the repository.** For a private repository, the resource's `authorization_token` needs access to it. The field is spelled `authorizationToken` in Java and PHP and `AuthorizationToken` in C# and Go. It follows the personal access token flow that every repository mount uses.

5. **You know where the files will land.** Setting `mount_path` is optional (`mountPath` in Java and PHP, `MountPath` in C# and Go). Left out, it becomes `/workspace/<repo-name>`, so a repository named `repo` appears at `/workspace/repo`.

6. **You trust the repository.** Its skills load without review, so inspect `.claude/skills` before mounting anything that accepts outside contributions.